**Q: Every turn, our backend regenerates the message list from the database, reordering and rewriting older turns as it goes. Would a Claude API message thread speed that up?**

Not with that design. A message thread lets each call after a conversation's first send only its new messages, and it suits many calls over one history that grows purely by appending. Code that rebuilds the history, as yours does when it reorders and rewrites older turns, gains nothing from a thread.

The pattern that fits leaves everything already sent untouched and adds new messages at the end, across many calls. Append-only history also matters for prompt caching on the Claude API, where an edit to anything already sent can restart the cache.